**Waiting for an MCP App widget without a fixed sleep**

Browser automation that reviews an MCP App, a tool carrying a UI widget, can wait on a deterministic signal from the MCP Inspector's Apps screen. The script polls until the state leaves `idle` and `loading` and becomes either `ready` or `error`, and after a failure it reads the cause from `data-app-error`. The state is exposed as `data-app-status`, so this selector matches once the app is ready:

```
[data-testid="apps-form"][data-app-status="ready"]
```